Port 8400 is the default API port of a self-hosted Claude Managed Agents server, the server that you run yourself along with its database and sandboxes. The API listener is on by default. As long as `server.addr` keeps its default, the server binds `127.0.0.1:8400`, a loopback address, and processes on other machines cannot send it requests. One setting, `server.addr`, controls both halves of the binding: you use it to pick a different address, a different port, or both.